**`displayContent` in Claude Code MessageDisplay output**

`displayContent` is the output field through which a Claude Code MessageDisplay hook replaces what appears on screen. The hook receives a batch of assistant text in `delta`, and Claude Code shows the value of `displayContent` in its place. The field goes inside `hookSpecificOutput`, next to `hookEventName: "MessageDisplay"`. If the hook omits it, the original text is displayed.

```json
{
  "hookSpecificOutput": {
    "hookEventName": "MessageDisplay",
    "displayContent": "Here is the plan:\n"
  }
}
```